**Q: What does "Authorization with the MCP server failed" in Claude usually come down to? I'd like a list to work through.**

Claude usually shows this connector error after the OAuth flow has started. The six most common causes are:

* **Issuer mismatch:** the metadata's `issuer` differs from the issuer that signs the tokens.
* **Audience mismatch:** the token's audience doesn't check out against your MCP server's canonical URL.
* **PKCE not supported:** the authorization server doesn't implement S256 PKCE.
* **Refresh failures:** expired refresh tokens should produce RFC 6749-compliant error codes.
* **Slow token endpoint:** `/token` sends no response bytes within 10 seconds.
* **Redirect to a different host:** Claude drops the `Authorization` header when it follows the redirect from the registered URL, and the target returns `401`.